The scope of Anthropic's prompt engineering guide for Claude is deliberately limited. It concentrates on those success criteria, the standards that define a good result for a use case, that prompt engineering is able to control. Other criteria fall outside that focus. A missed criterion or a failing eval (an empirical test against the criteria) is not always best solved by prompt engineering, and latency and cost are examples where another approach is sometimes easier.